After once finding an access token pasted into a build script, Devon became careful about where his GitHub credentials go. He likes the idea of Claude fixing issues remotely, but he reasons that anything able to clone his code and push a branch must be holding his login somewhere it could read.

Claude Code cloud sessions are arranged differently. A cloud session runs Claude Code in an isolated virtual machine on cloud infrastructure, and GitHub authentication is managed through a secure proxy, an intermediary between that machine and GitHub. As a result, Devon's credentials never exist directly in the environment where Claude is working. His repository is still cloned into the virtual machine, and Claude still pushes its finished changes to a new branch.